A crossword-puzzle publisher keeps a release checklist, and its developer wants a line describing how to recognize that a pending connector review has been dropped. The publisher asked for the review so that solvers could open an account as they add its connector in Claude.

The feature involved is sign-up from your connector, which displays a dialog box offering **Continue with Claude**. It is part of signing in with Claude, a Beta Service whose behavior can change.

Two connector statuses belong on the checklist: **Test link only** and **Not approved**. When a change to the OAuth app used by the live server starts a review, that cancels an open connector review request, and the request's connectors return to one of those two statuses. The checklist's next line is the remedy, which is to request the connector review again after the app's review ends.